**`JOURNAL_PATH`: where subagent results are recorded**

`JOURNAL_PATH` points to the local JSON file that Anthropic's Python orchestration mode example for the Claude API uses as its journal. The journal is content-addressed: each entry is filed under the SHA-256 hash of a subagent's prompt, and the entry's value is that subagent's result. A subagent is one of the parallel agents in a fan-out. The file is consulted before any subagent is dispatched, and a recorded result is returned when one exists. It is there because restarting a fan-out of dozens of subagents from the beginning is expensive.

```python
key = hashlib.sha256(prompt.encode()).hexdigest()
cached = _load_journal().get(key)
if cached is not None:
    return cached
```